**A teammate says "Claude Platform on AWS" is just a new name for Claude on Amazon Bedrock. True?**

Your teammate is mistaken: they are separate offerings. Claude on Amazon Bedrock, on the `bedrock-runtime` endpoint, means calling Claude through Bedrock's `InvokeModel` and `Converse` APIs. Claude Platform on AWS is an alternative to it that Anthropic operates.

Besides who runs it, two things characterize Claude Platform on AWS. Billing goes through AWS Marketplace, and access to new features typically arrives on the same day. Note the word "typically": same-day access is the usual case and not a promise for every feature.

If your team already runs on Bedrock and wants to switch, Anthropic provides a migration guide for existing Bedrock users.